**Which tools does this session have? (Claude Agent SDK, TypeScript)**

The answer is in the session's `SDKSystemMessage`, whose `tools` array covers MCP tools as well and shows the Agent tool under its earlier name, `Task`. Convert earlier names with `LEGACY_TOOL_NAME_ALIASES` first if you want to pick out the known built-ins. A static list can't stand in for this array: `TodoWrite`, off by default, still appears in `BUILTIN_TOOL_NAMES`. Both constants are alpha and need Agent SDK v0.3.301 or newer.

```typescript
function knownBuiltins(tools: string[]): string[] {
  return tools
    .map((n) =>
      Object.hasOwn(LEGACY_TOOL_NAME_ALIASES, n) ? LEGACY_TOOL_NAME_ALIASES[n] : n
    )
    .filter((n) => (BUILTIN_TOOL_NAMES as readonly string[]).includes(n));
}
```